**Warnings for direct and gateway sessions about a check that is ending**

Sessions that reach Anthropic directly or through a gateway could see two new warnings from December 7, 2026, when Claude Code 2.1.339 shipped. One covered upcoming changes for hooks that edit tool input. The other appeared only where such a session does not get the server-side replacement check. Both were about the same event, the end of the built-in safety check in auto mode.